Over an afternoon of work on a mobile app, Jonas has corrected Claude several times. He would like those corrections to become standing rules, but he does not want to scroll back, collect each one and phrase them all himself.

Hookify, a guardrail plugin from the Claude marketplace, has a mode for this. When the `/hookify` command is run without arguments, the plugin analyzes the recent conversation and auto-generates rules from behaviors the user has corrected:

```
/hookify
```

The raw material is the set of corrections Jonas already made in the recent conversation, so he supplies no instruction. This differs from running `/hookify` followed by a sentence, where the rule is created from the explicit wording. Afterward he can run `/hookify:list` to see which rules are active.